**Q: In k12-lesson-plan-creation, `lesson.json` is the layout file that controls how each page looks, correct?**

No. Anthropic's `k12-lesson-plan-creation` skill says that `lesson.json` "fixes WHAT each document carries, not how a page looks." It is the lesson's common baseline. Claude is told to read `references/output.md` first, then `references/lesson-json.md`, and then write one complete `lesson.json` for the whole lesson. Every output path makes its documents from that single file, so the lesson plan, student materials and observation template draw on the same baseline whether they come out as Claude Docs and Design pages or as Word documents.